The Role category of Zoom's classic OAuth scopes contains three scopes. `role:master` is described as "View and manage sub account user roles", `role:read:admin` as "View all user roles" and `role:write:admin` as "View and manage all user roles". This category is one of many in the classic scopes reference that the Zoom plugin's oauth skill bundles in the anthropics/knowledge-work-plugins repository.